A firmware team keeps its code in Perforce. Yusuf wrote a script that syncs the files into the right folder for each Claude Code cloud session, yet the folder gets rejected even though every file is there.

In a Claude Code self-hosted environment (public beta on Team and Enterprise plans), his script is the `checkout` lifecycle hook, which replaces the runner's built-in clone and fetch. After the hook returns, the runner verifies that `CLAUDE_RUNNER_CHECKOUT_PATH` contains a `.git`. For a non-git source such as Perforce or an unpacked tarball, he sets `CLAUDE_RUNNER_SKIP_GIT_VERIFY=1` in the runner's environment to skip that check.

Skipping the check doesn't enable git-based flows. Working-branch creation and pushing results require a git checkout, so Yusuf needs a `post-session` lifecycle hook to export outcomes from the non-git tree.